**Old names to search for in C# message code when moving to `Anthropic` v13**

Searching a C# project for a few identifiers finds part of the Claude API v13 upgrade work (API version `2026-10-21`):

| Found in v12 code | Use in v13 |
| --- | --- |
| `MessageParamContent` | `MessageContentParam` |
| `BetaMessageParamContent` | `BetaMessageContentParam` |

Also look for `ClearAt` and `OutputConfig`. A beta user or assistant message class does not have these properties in v13, so code that sets them needs the beta class for system messages, `BetaSystemMessageParam`.